**I'm building an admin screen where people edit Claude Managed Agents agents. How do I stop someone from saving over a colleague's newer edit?**

Send the `version` you last read along with the update. In Claude Managed Agents (beta), the update then applies only if the agent is still at that version, and this is the recommended default for interactive callers. With the Python SDK:

```python
updated_agent = client.beta.agents.update(
    agent.id,
    version=agent.version,
    system="You are a helpful coding agent. Always write tests.",
)
```

The value must be at least 1 and must match the agent's current version. A mismatch returns a 409 error, and that holds even when the fields you sent already equal the stored values. On a 409, reread the agent and retry with the version you just fetched.